**`BUILTIN_TOOL_NAMES` and `LEGACY_TOOL_NAME_ALIASES` (Claude Agent SDK, TypeScript)**

`BUILTIN_TOOL_NAMES` and `LEGACY_TOOL_NAME_ALIASES` are two constants for checking tool names that your application's users enter. Both spell each name the way you write it in permission rules, hook matchers, and the `tools` and `disallowedTools` options. Import them from `@anthropic-ai/claude-agent-sdk` or from `@anthropic-ai/claude-agent-sdk/core`. They are alpha and require Agent SDK v0.3.301 or later.

```typescript
import {
  BUILTIN_TOOL_NAMES,
  LEGACY_TOOL_NAME_ALIASES,
} from "@anthropic-ai/claude-agent-sdk";
```